**Custom `wait` defined by `tool_addition`: the available fixes**

A custom tool called `wait`, when introduced by a `tool_addition` block, takes the place of the async wait tool in a Claude Messages API conversation. The general fix is a new name, applied to every block that defines the tool and to its earlier calls in `messages`. If Claude never called the tool, deleting the block also works, and that is the fix named in the error message for `must leave the wait tool available after its last message`. A later reference to `wait` has no restoring effect before one of these edits.